Grace edits the newsletter of a community garden and wants feedback on a long draft. She would like to go through proposed changes one by one, keeping some, discarding others and leaving notes on the rest, without writing out a paragraph of instructions for each.

The `document-critique` template in the Playground plugin handles document review. It presents suggestions with an approve/reject/comment workflow, so Grace's three reactions each have a matching action: approve what she keeps, reject what she discards, and comment where she has a note. The template is one of four that come with the plugin's playground skill. A playground is a self-contained HTML file with controls, a live preview and a prompt output with a copy button, and its final step is copying the generated prompt back into Claude.